**A Claude Tag bundle that holds more than PR Steward needs**

A Claude Tag bundle is turned on for PR Steward as a whole: the switch covers every credential in it, for each pull request that PR Steward works on in the organization. If an existing bundle contains more than PR Steward needs to build or test your code, leave that bundle's switch off. Create another bundle with the needed credential alone, and turn on PR Steward for the new one.